A system prompt in the Claude API TypeScript SDK belongs in `system`, a top-level parameter of `client.messages.create` that sits beside `model` and `messages`. The value can be a plain string. It can also be an array of text blocks, a form that allows a block to carry `cache_control`, the marker used for prompt caching.

```typescript
const response = await client.messages.create({
  model: "claude-opus-5-6",
  max_tokens: 16000,
  system: [
    { type: "text", text: STABLE_SYSTEM, cache_control: { type: "ephemeral" } },
  ],
  messages: [{ role: "user", content: "How do I read a JSON file?" }],
});
```